Redeeming fallback credit depends on who writes the retry of a refused Claude request. Fallback credit is the Claude Platform mechanism that bills already cached conversation content at the cache read price when the request moves to a fallback model. A developer who writes the retry must send the token from the refusal along with it. Server-side fallback and client-side fallback need no such step, because both apply the credit on the developer's behalf. Redeeming the credit is one of the ways to control spend on fallbacks.